**Finding the right key for each credential in a hand-written configuration**

Each credential detail has its own place in a hand-written Claude Desktop on 3P configuration for Claude Models on Google Cloud (Anthropic managed), Anthropic's Claude API billed through Google Cloud. In-app Google sign-in relies on an OAuth client, whose ID belongs in `inferenceVertexOAuthClientId` and whose secret belongs in `inferenceVertexOAuthClientSecret`. A Google credentials JSON file is located by its absolute path in `inferenceVertexCredentialsFile`. For a helper script, an executable that prints a Google access token, the absolute path is the value of `inferenceCredentialHelper`.